**Q: We budgeted a sprint to build glue code so Claude Code can reach our Claude API resources. Roughly how much will we have to write?**

None, if you go through the `ant` CLI. With the CLI installed and authenticated, Claude Code runs `ant` commands itself, parses their structured output, and uses the results to finish the request. No custom integration code is involved. These are typical requests:

* "List my recent agent sessions and summarize which ones errored."
* "Upload every PDF in `./reports` to the Files API and print the resulting IDs."
* "Pull the events for session `session_01...` and tell me where the agent got stuck."